**A working store is half of the verification**

Clients should stay stopped even when the server log of a self-hosted Claude Managed Agents stack says that storage works. After a Docker Compose restart for the Files API (in preview), the sandbox service must also have logged `sessions get their files under /mnt/session`. Bring clients back once you have seen both signals, which come from the `sandbox` log and the filtered `cma-server` log:

```bash
docker compose logs sandbox
docker compose logs cma-server | grep 'file store'
```